**Our file-level dependency graph came out with no cycles. So under the Claude Code Migration Kit we're done checking for them, yes?**

Not yet. The dependency-map prompt, `prompts/01-dependency-map.md`, calls for a second check. After the script computes the order and cycles among files, Claude condenses the graph to the target's crate, package or module boundaries and looks for cycles again. The prompt gives the reason this way: "a clean file graph does not mean a clean partition, and the partition is the level the compiler enforces." The partition here is the grouping of files into those crates, packages or modules. The final report for the step lists cycles at both granularities.